**Q: If Claude Desktop on 3P deletes an idle SSH Code session, what happens to anything still running on the server?**

With `codeSessionRetentionIncludeSshAndWsl` on (version 18.19841.0 and later, with the retention period `codeSessionRetentionDays` set), SSH and WSL sessions normally go after the period plus 7 idle days. On a connected host, the app first ends Claude Code that is idle as far as it can tell, and work the app cannot see ends with it.

Two things delay the deletion: work the app knows about, such as background commands or queued messages, and being unable to end Claude Code. The delay usually runs to the period plus 37 days. After that the work is stopped or lost, although Claude Code may still run.